**Choosing how firmly to ask for a helper**

Hannah, a QA lead, finds that waiting for Claude to choose the right helper isn't always enough. Some days she wants to suggest one, some days insist, and occasionally work with a single helper for hours.

Claude Code's subagents are specialized assistants that Claude normally delegates to automatically. Three ways of invoking one explicitly escalate from a one-off suggestion to a session-wide default:

1. **Natural language.** She names the subagent in her prompt, with no special syntax. Claude decides whether to delegate, and typically it does.
2. **@-mention.** This tells Claude to run the subagent for one task.
3. **Session-wide.** The whole session runs as that subagent, through the `--agent` flag or the `agent` setting.

A natural-language request looks like this:

```text
Use the test-runner subagent to fix failing tests
```

For the long sessions, she launches with `claude --agent test-runner`.